**A credential that outlasts the person who made it**

Automation that calls Claude Platform may need to keep running after the engineer who set it up is removed from the organization. A personal key would fail in that case. The type that continues to function is the service account key, which is linked to a non-human identity called a service account. It does have its own cutoff, since archiving that identity makes the key unusable.